`mcp.allowed_hostnames` governs connections that the server makes, while `egress.allowed_hostnames` governs traffic that sandboxes send. In self-hosted Claude Managed Agents, the first names the MCP servers that the server itself can connect to, and the server connects to none when it's unset. The second names the public hosts that sandboxes can reach through the egress gateway, and it's set only with `egress.gateway_enabled: true`. Neither list has a default, and both match exact hostnames.